**How Agent Skills enter a Claude Messages API request**

Agent Skills extend Claude with specialized expertise for jobs such as building documents. In the Claude API, a request gains access to a Skill through the `container` parameter of the Messages API. That parameter holds a `skills` list, and the list defines which Skills Claude can use while answering.

```python
container={
    "skills": [{"type": "anthropic", "skill_id": "pptx", "version": "latest"}]
}
```

Each entry in this Python example has three fields. The `type` value `"anthropic"` says that Anthropic manages the Skill. The `skill_id` identifies the Skill, and `"pptx"` is the identifier of the PowerPoint Skill. The `version` value `"latest"` asks for the most recently published version.

The list is only part of the setup. Skills require code execution, so the same request enables the code execution tool in `tools`, and its `model` has to be one that supports that tool:

```python
tools=[{"type": "code_execution_20260521", "name": "code_execution"}]
```

Once the request arrives, Claude does the matching itself. Consider a call to `claude-opus-5-6` with the PowerPoint Skill listed and a user message asking for a presentation. Claude determines that the PowerPoint Skill is relevant to the task and loads the Skill's full instructions. This step is the second level of progressive disclosure, the staged way in which Claude takes in a Skill. At the first level Claude has only each Skill's metadata, meaning its name and description. After reading the full instructions, Claude runs the Skill's code, and that code creates the presentation.